Three questions settle whether a Claude API tool should stream its input without buffering. Is the request streamed, through `stream=True`, `client.messages.stream(...)` or a tool runner with streaming on? On a non-streaming request the setting is ignored. Is the tool user-defined? Server tools, among them `mcp_toolset`, `code_execution` and `web_search`, do not have it as a valid field. Can the client handle invalid JSON? If not, the setting should stay off. When all three answers are yes, the recommended default is `eager_input_streaming: true` on that tool.